A developer can complete your organization's sign-in in Claude Code and still work without your Enterprise Admin Console settings. The cause is an earlier sign-in to a Claude apps gateway that is still active on a computer lacking managed settings, which keeps sessions on the gateway. The switch **Allow sign-in from Claude Code in terminals and IDEs** won't prevent it, but `forceLoginOrgUUID` limits it. Two signs identify the situation: `/status` reports `Cloud gateway` for a session following a gateway's own settings, and the sign-in prints `Claude Code still uses the gateway at`.